A hard boundary on the machines that users can reach comes from an organization's network or zero-trust controls. Claude Desktop's host restriction covers less: it decides which hosts Desktop itself connects to for SSH sessions and leaves network egress alone. Admins who need the stricter guarantee run those controls alongside the managed settings key that holds the approved hostname patterns, `sshHostAllowlist`.